`EnvironmentWorker` is the SDK worker for self-hosted Claude Managed Agents sandboxes, available in Python, TypeScript and Go. For memory stores, the public beta collections of text documents that persist across sessions, it downloads each attached store to `/mnt/memory/<store-name>/` and reconciles the copy with the store on an interval. The `ant` CLI worker is different in this respect: it does not mount memory stores.